**How the data retention exemption shows up in a live request**

Through the data retention exemption, an organization that already has Legacy zero data retention (Legacy ZDR) can use supported Covered Models, the models that otherwise require data retention, under Legacy ZDR. Companies can get it through the application for Enterprise Frontier Safeguards (EFS, beta). To verify it, call a supported Covered Model from a Legacy ZDR workspace in an internal use organization. A successful request shows that the exemption is active. A data retention error is less conclusive, because both a missing exemption and an unsupported model produce it. The check applies on Claude Platform, Claude Platform on AWS and Claude Models on Google Cloud (Anthropic managed).